The `matter-close` skill, part of the litigation-legal plugin in Anthropic's claude-for-legal repository, records the end of a legal matter in several files. One of them is the matter's own file, `~/.claude/plugins/config/claude-for-legal/litigation-legal/matters/[slug]/matter.md`, where `[slug]` is the matter's identifier. For this file, the skill tells Claude to add a closing block at the end and to leave the earlier sections unmodified. Its stated reason is that those sections are the historical intake, the record written when the matter first entered the portfolio.